Priya maintains a small scheduling app and wants to know which calls Zoom offers for its shared drawing boards before she promises a feature to her team. She would like a single list she can trust rather than paths pieced together from blog posts.

The Zoom plugin, a partner-built Claude plugin in Anthropic's knowledge-work-plugins GitHub repository, carries such a list in its rest-api skill. The file `skills/rest-api/references/whiteboard.md` is the Zoom Whiteboard API reference. It is an endpoint inventory: each operation appears with its method, path, summary and operation ID. Its methods and paths are generated from the `paths` object of the official Zoom API Hub OpenAPI document, so the list mirrors Zoom's own definition:

```
https://developers.zoom.us/api-hub/whiteboard/methods/endpoints.json
```

Priya can scan the inventory to discover what exists, and that JSON address is its canonical source.